The saas-msa-review skill in Anthropic's commercial-legal plugin tells Claude what to offer when a legal research tool returns few or no results on a statutory override. After reporting the number of results and noting thin coverage, Claude lists four options:

1. Broaden the search query.
2. Try a different research tool.
3. Search the web, with results tagged `[web search — verify]` and checked against a primary source before anyone relies on them.
4. Flag the point as unverified and stop.

Claude is then to ask which option the user wants.